When deciding where to put `model`, `system`, and `tools` in Claude Managed Agents (beta), place all three on the agent, because the session never holds them. Each run gets its own session, while the agent behind it is created only once and then referenced by its ID. This required arrangement is known as the Agent (once) → Session (every run) flow.